**Applying `sshTransport` at once on Windows**

`sshTransport` chooses the SSH client in Claude Desktop, but a change to it doesn't move a host that is already connected. The connected host keeps its client until the connection drops, which can take days. To apply the change at once on a Windows device, the user quits and reopens Claude Desktop. This has a risk: the reopened app can fail to rejoin the engine, and a turn that still runs on the host is then cut short.